**The `ant` CLI for API key users**

`ant`, Anthropic's CLI, is a separate install even when you authenticate to the Claude API with an API key. The CLI examples in the Agent Skills quickstart run only once the tool is on the machine. After installation, `ant` reads the `ANTHROPIC_API_KEY` environment variable automatically, the same way the Claude SDK does.

```bash
curl -fsSL https://platform.claude.com/install/ant.sh | sh
export ANTHROPIC_API_KEY="sk-ant-..."
```

The install line above works on macOS, Linux and WSL.